Python developers who withheld or swapped the Claude API key per call must retarget that code after installing `anthropic` 2.0.0 (API version `2026-10-21`). The key now rides in a bearer header, so `{"X-Api-Key": omit}` no longer withholds it, and `{"X-Api-Key": other_key}` puts a second key next to the client's. Both jobs are now done with the `Authorization` entry of `extra_headers`.

```python
# No longer keeps the key off
extra_headers={"X-Api-Key": omit}
# Use instead
extra_headers={"Authorization": omit}

# Both keys go out
extra_headers={"X-Api-Key": other_key}
# Use instead
extra_headers={"Authorization": f"Bearer {other_key}"}
```